**Worked example: matching questions about an industry to the `/market-trends` framework**

Suppose an analyst wants to study the home fitness equipment industry with `/market-trends`, a slash command in the research-agent demo from Anthropic's anthropics/claude-agent-sdk-demos repository. The command's prompt contains a Trend Analysis Framework, a numbered list of areas to investigate. The analyst's questions can be matched to four of those areas.

*"Which developments matter most?"* This belongs to Emerging Trends, where the command asks for the top 5-7. For each, the prompt wants to know what the trend is, why it is happening now, who is driving it, what the evidence is, and what impact is projected.

*"Do buyers want something different than before?"* Consumer/Business Behavior answers this. It covers preferences that are shifting, use cases that are new, and expectations that are changing.

*"Have the rules for the industry moved?"* The Regulatory and Policy part takes this up under three topics: new regulations, policy changes and compliance requirements.

*"Who is putting money in, and who is buying whom?"* Investment and Funding examines where money is flowing, along with VC (venture capital) trends and M&A (mergers and acquisitions) activity.

*"What do specialists expect next?"* That question goes to a fifth area, Expert Predictions, which draws on forecasts from analysts, the opinions of industry leaders and the themes of conferences.

When the trends are written up, the command asks that each one receive a "Trend Confidence Score". The available ratings are High, Medium and Low, so each home fitness trend in the analyst's report is meant to carry one of the three.